# Worked example: Claude Code managed settings for an iOS team

An administrator maintains managed settings, the Claude Code settings an organization deploys. This deployment already requires the sandbox and has `disableSideloadFlags` on. The iOS team sends five requests.

**1. "Xcode needs to pass its MCP server to Claude Code."** The administrator adds `allowedMcpConfigFlagServers`, a managed-only key that lets an app such as Xcode pass an MCP server while `disableSideloadFlags` is on.

**2. "Claude should use the iOS Simulator pane on desktop."** Since managed settings require the sandbox here, the matching key is `allowMobileSimulatorToolsOutsideSandbox`, which is also managed-only.

**3. "Keep our machines on the providers and organization we use."** `allowedProviders` limits which API providers a machine may use. `allowedAdminConsoleOrgUUIDs` lists the Enterprise Admin Console organizations whose settings a machine accepts. Both are managed-only.

**4. "Our self-hosted runner host restricts login, and we need `--nested-model-access` on it."** The managed-only `allowNestedModelAccessUnderForceLogin` allows that flag on such a host.

**5. "Narrow the model choice and turn extended thinking off."** `availableModels` restricts which models users can pick, and `alwaysThinkingEnabled` turns extended thinking off for every session. These two differ from the rest because they go in any settings file. The administrator can deploy them, or the team can put them in the project's `.claude/settings.json`.

Requests 1 to 4 depend on the administrator, while request 5 does not.